Locating the plant's profile (at `profile_path`) and any rate (at `rates_path`) begins with the `find` command of the plugin's shared `plant_setup.py` script:

```
python3 -I <this skill's folder>/../../shared/scripts/plant_setup.py find
```

The working directory must stay the task's own folder, with no change of directory into the plugin, and the `setup_page_first` step comes before those two paths are read. This is the opening instruction given to Claude by `supplier-quote-request`, a skill in the Claude for Manufacturing plugin.